`ClaudeModel(id:capabilities:)` covers model IDs that have no compiled-in constant in your installed copy of Claude for Foundation Models, the beta Swift package for using Claude in Apple's Foundation Models framework. You state explicitly what the model accepts, and the package deliberately offers no shorthand that guesses:

```swift
let model = ClaudeModel(
  id: "claude-experimental-x",
  capabilities: .init(samplingParams: false, effortLevels: [.low, .high])
)
ClaudeLanguageModel(name: model, auth: auth)
```

In this snippet `auth` is your credential value. Constants for new models come with package releases, and looking at `ClaudeModel` in Xcode shows the ones that currently exist.